A custom permission dialog in a Python Agent SDK application can draw a headline, a button label and a subtitle from the context object given to the permission callback. The headline is a complete sentence like `Claude wants to read foo.txt`, found in `title` and preferred as the main text whenever it is set. The label is a brief phrase like `Read file`, found in `display_name`. The subtitle is `description`. All three are fields of `ToolPermissionContext` and can be `None`.

```python
headline = context.title
button_label = context.display_name
subtitle = context.description
```